**Claude Code cloud sessions: general availability**

Claude Code cloud sessions are sessions of Claude Code that run on cloud infrastructure managed by Anthropic. The feature was formerly called Claude Code on the web. Anthropic announced in the Claude changelog on claude.com that cloud sessions had left their research preview and become generally available. The changelog entry is titled "Claude Code cloud sessions are now generally available."